**If someone leaves a setting blank in their plugin's `.local.md` file, the plugin-dev complete example fills in a default, right?**

Right. In the complete example of `parsing-techniques.md`, from the plugin-settings skill in Anthropic's plugin-dev toolkit for Claude Code, every field gets a fallback immediately after it is extracted from the YAML frontmatter. The mechanism is bash default expansion, `${VAR:-default}`, which substitutes the default when the value is empty:

```bash
ENABLED=${ENABLED:-true}
MODE=${MODE:-standard}
MAX_SIZE=${MAX_SIZE:-1000000}
```

A blank `enabled` therefore becomes `true`, a blank `mode` becomes `standard`, and a blank `max_size` becomes `1000000`. These sample fallbacks match the values the script assigns when the settings file does not exist at all.